**Q: What's the right order of steps for retiring a channel where Claude is still answering people?**

Switch Claude off first, on that channel itself, and then send the removal. The Claude Tag API (in beta, limited to Claude Enterprise organizations) checks whether Claude is on, counting both the channel's own setting and one that it inherits. When either leaves Claude on, the response is `400` with `slack_channel_enabled`, and nothing is removed. The fix for that error belongs on the channel, not on its workspace.

Organizations with a restricted compliance configuration, such as zero data retention, are the exception to this sequence. They can't turn Claude off through the API, and their removal requests go through even with Claude on.